Mei, a launch coordinator, typed "Find information about the product launch" into her company's search project in Claude and got an answer too broad to use.

Claude enterprise search, on Team and Enterprise plans, gives better results with more precise requests. Naming the sources helps, so Mei can write "Search Slack and Google Drive for discussions about the Q4 product launch." A date range tightens things further, as in "Summarize emails from last week about the budget review." When she needs a rounded picture, she can combine several sources in one request: "Compile information from SharePoint documents, Slack discussions, and meeting notes about our hiring process." For thorough research on a complex question, she breaks it into steps, asking Claude to search one source at a time and then synthesize the findings.